After his prompt was blocked, a game developer asks the team's gateway administrator which exact words set off the Amazon Bedrock guardrail. He has also inspected the reply for clues and found none.

The Claude apps gateway provides the words in neither place. With `guardrail_trace: true` on the Bedrock upstream (Claude Code v2.1.314 or later on the gateway server), the gateway writes a `guardrail.trace` event to its audit log. That event omits the text a filter matched, including the `match` field of Bedrock's trace. The gateway also removes Bedrock's trace data from every reply, streamed or not, so developers never receive it.

The administrator can still tell him what the event records when AWS sends filter detail: which filters fired, under which policy, and whether on the `input` or `output` side.